An e-learning company's essay-feedback agents run on self-hosted Claude Managed Agents on Kubernetes. The team is rolling back an upgrade and has an encrypted backup file, its key, and `age` 1.4.0 or later. The task is to load that file without touching the current database.

Connect to the `postgres` database as a database administrator and create a second database. `<database>` and `<role>` come from the server's connection string.

```sql
CREATE DATABASE <database>_restored OWNER <role>;
```

Then decrypt and load the backup, using a `pg_restore` with the same major version as the database server. The connection string must name `<database>_restored`.

```bash
age -d -i cma-backup.agekey cma_server-<old-version>.dump.age \
  | PGSSLMODE=require pg_restore -d '<connection-string-for-restored-database>' --no-owner --exit-on-error
```

Replace the key and backup names with their paths. If an error appears, fix its cause, run `DROP DATABASE <database>_restored;`, and repeat both the creation and the load.